The tabular-review skill, part of the corporate-legal plugin in Anthropic's claude-for-legal GitHub repository, includes a Google Sheets output spec at `corporate-legal/skills/tabular-review/references/gsheets-output.md`. It is written for teams on Google Workspace. The workbook it describes has the same structure as the skill's Excel output, built with Sheets-native mechanics. When both the Excel and Sheets paths are available, the spec tells Claude to ask the user which one they prefer and not to guess from the environment.